`503` is usually temporary in the Claude Tag API (beta, Claude Enterprise organizations only), but when it doesn't clear, stop retrying. If the request adds or updates something in a Claude Tag Bundle, ask your Anthropic account team whether your organization stores data outside the US. Such an organization receives `503` whenever it adds a repository or plugin, or adds or updates a credential or domain entry. For repositories, also check that Claude's GitHub App isn't blocked. Contact support if neither cause applies.